**Updating alerts and wrappers for Claude Code 2.1.352**

Alerts that match `may be severed` or `NOT reaching the child` have nothing to match after Claude Code 2.1.352, since that text was removed; the replacements are `WARNING` lines containing `NOT delivered` or `never acked`. Wrappers may need attention too. With workspace trust, `EnterWorktree` now turns down submodules and any repository the session did not start with, and the ways around it are `cd` or `--add-dir <path>` in the wrapper. The changelog marks both as breaking changes to the self-hosted runner.